**Inspecting and changing mounts once the session exists**

After a Claude Managed Agents session (beta) has been created, Java code can still look at its resources and modify one. Looking takes the session ID and uses `list`:

```java
var listed = client.beta().sessions().resources().list(session.id());
```

Modifying takes a resource ID and a parameters object and uses `update`, shown here for the token of a mounted GitHub repository whose resource ID is `repoResourceId`:

```java
client.beta().sessions().resources().update(repoResourceId, ResourceUpdateParams.builder()
    .sessionId(session.id())
    .authorizationToken("ghp_your_new_github_token")
    .build());
```

Both methods are reached through `client.beta().sessions().resources()`.